**Rebuilding workspaces from chat transcripts**

A sports league's developer wants a directory of each club's shared Claude workspace and its reference files. So far he walks chat messages and guesses which uploads belong together.

The workspaces are claude.ai projects, which bundle related chats with custom instructions, knowledge base content, and attached files or text documents. For Claude Enterprise organizations, the Compliance API exposes them directly, using a Compliance Access Key with `read:compliance_user_data`:

- List projects returns project metadata.
- Get project details returns one project's details.
- List project attachments returns what is attached to a project.
- Get project document content returns a text document's content.

Clubs using the new projects experience, in which Claude runs the work in remote sessions, come back from these same endpoints. Their attachment lists are sorted by file path where other projects use `created_at`.